**Detecting non-UTF-8 file content (TypeScript Agent SDK)**

A file read as text through the TypeScript Agent SDK's `readFile()` may contain bytes that aren't valid UTF-8. From Claude Code v2.1.317 onward, the response flags this situation by setting `lossy` to `true`. The remedy is a second `readFile()` call for the same file that requests `encoding: 'base64'`, so that `contents` comes back as base64 data instead of text.